A system card exists for Claude Sonnet 5.5, hosted on Anthropic's website at https://www.anthropic.com/document/claude-sonnet-5-5-system-card. Its subject is the model's safety evaluations along with the deployment decisions made for it. This card concerns Claude Sonnet 5.5 (`claude-sonnet-5-5`), the legacy Sonnet model; the current Sonnet model is Claude Sonnet 5.6. The card's address is on www.anthropic.com, not on platform.claude.com.